While prototyping a travel-expense auditing agent on Managed Agents, Tomás searches for the switch that would let it draw on the prioritized throughput his employer already pays for. He cannot find one because none exists. That throughput is Priority Tier, part of the Claude API's legacy service tiers, and service tiers are not available on Managed Agents. The Messages API is where they work. Any step that must run on Priority Tier therefore has to be a Messages API call to the model version named in the company's commitment, as in this Python SDK example:

```python
client = anthropic.Anthropic()

message = client.messages.create(
    model="claude-sonnet-4-6",
    max_tokens=1024,
    messages=[{"role": "user", "content": "Categorize this taxi receipt."}],
    service_tier="auto",
)
print(message.usage.service_tier)
```

With `"auto"`, the call uses Priority Tier capacity if available. Commitments are no longer sold, so this route is open only to organizations that already hold one, until their contract ends.